**My card is registered at one address, but the business that actually uses Claude is based somewhere else. Can the billing address be different from the card's?**

Yes, but you have to request it. Contact Anthropic's Support team and include documentation that verifies your primary business location. Non-US customers send a VAT registration certificate matching the requested location. US customers send state of incorporation, business license, or tax ID documentation. This is relevant on Claude Pro, Max and self-serve Team plans and on self-serve API accounts (usage tiers 1-4), where the billing address otherwise follows the payment method. After verification, your billing address won't automatically update when you change payment methods.